# Timeline: the policy check events from one Claude Desktop device

This sequence follows one device on which Claude Code managed settings replace the organization's Claude Desktop policy and omit some limits. The organization has set `otlpEndpoint` and has not set `otlpDesktopLogLevel` to `off`, so its collector receives `desktop_local_policy_check_failed`. The device runs a version at or above 19.28495.1, which the `why` attribute requires.

1. **First Code session.** The sandbox settings are missing. Claude Desktop sends the event with `tab` set to `code` and `why` set to `sent_sandbox`. The `session_id` attribute holds Claude Desktop's ID for the session that got the answer.
2. **Second Code session, same limits missing.** No new event arrives, because the first finding is sent once for Code sessions.
3. **First session in the Claude tab with a missing limit.** These sessions are counted separately, so an event arrives with `tab` set to `cowork`.
4. **Different limits go missing.** Claude Desktop sends the event again. If permission rules are now the first kind of missing limit, `why` is `sent_rules`.
5. **Claude Desktop restarts and a limit is still missing.** The event is sent again.
6. **The check passes, and a limit is missing afterward.** One more event follows.

The `why` value is a single word for the first kind of limit that is missing, and it can also be `settings_unanswered`, which means that Claude Code didn't say which settings it applies. For the missing limits themselves, use the warning that Claude Desktop writes to `main.log` and to the diagnostic report on the device. That warning also gives the affected session types and the fix.